**I'm writing one shared agent harness for every Claude model we use. Fine to switch the advisor reminder on globally?**

No, make it depend on the executor, the model doing the task and calling the advisor tool (beta). Anthropic tested this reminder, an extra user message urging a consult with the stronger advisor model, and results split by executor. Opus pass rates dropped slightly, so Opus executors should not be nudged. Sonnet pass rates didn't measurably change. If you still nudge a Sonnet executor, first measure the turn at which it normally makes its first advisor call, and if it calls reliably from that turn, place the reminder later. The measured improvement, roughly 7 percentage points, belonged to Claude Haiku 4.5.